# How to Work Through the Zoom Plugin's iOS Meeting SDK Files

A developer embedding Zoom meetings in a native iOS app can use `zoom-meeting-sdk-ios`, a skill in the partner-built Zoom plugin for Claude. It is found in the anthropics/knowledge-work-plugins GitHub repository at `partner-built/zoom-plugin/skills/meeting-sdk/ios/SKILL.md` and concerns the Zoom Meeting SDK.

**Step 1: Confirm that the project fits.** The skill applies to iOS apps that embed meetings with either the default UI or a custom UI. Its scope also takes in PKCE plus SDK authentication, host start with a ZAK, and mobile lifecycle handling.

**Step 2: Read the linked files in their listed order.** The skill's "Start Here" list numbers nine files:

1. `ios.md`
2. `concepts/lifecycle-workflow.md`
3. `concepts/architecture.md`
4. `examples/join-start-pattern.md`
5. `scenarios/high-level-scenarios.md`
6. `references/ios-reference-map.md`
7. `references/environment-variables.md`
8. `references/versioning-and-compatibility.md`
9. `troubleshooting/common-issues.md`

The two concept files, on lifecycle workflow and architecture, come before the join/start pattern example. Reference files on environment variables and on versioning and compatibility come later, and the file on common issues closes the list.

**Step 3: Use the runbook for preflight and debugging.** Under a separate "Operations" heading, the skill links to `RUNBOOK.md`, which it describes as a "5-minute preflight and debugging checklist."

**Step 4: Go to Zoom's own material for more detail.** The skill gives the documentation address as https://developers.zoom.us/docs/meeting-sdk/ios/ and the API reference address as https://marketplacefront.zoom.us/sdk/meeting/ios/annotated.html. It also names `../SKILL.md` as a broader guide.